# How to gate the Claude Office add-in by file location

The `access_policies` setting, covered by the claude-for-msft-365-install plugin in anthropics/financial-services, can match the open document's location with a `file_path` identifier.

```json
{
  "effect": "deny",
  "action": "addin.access",
  "resource": {
    "type": "open_file",
    "identifiers": [{ "type": "file_path", "startsWith": "//fileserver/restricted/" }],
    "description": "Restricted share"
  }
}
```

1. **Spell the path as Office reports it.** Only three normalizations apply: ASCII letters are case-folded, `\` and `/` are equivalent in Windows paths, and a `file:` URL is read as the path it names. Non-ASCII characters must match exactly.
2. **Finish the prefix with a separator.** Without one, `//fileserver/restricted` also matches `//fileserver/restricted-archive/`.
3. **Add an identifier for each alias.** Mapped drive letters, DFS namespaces and other server names are not resolved. Identifiers in a resource are ORed, so any listed spelling matches; an empty `identifiers` array never does.
4. **Percent-encode SharePoint and OneDrive prefixes**, writing `%20` for a space.
5. **Give path rules their own statements.** Add-in versions released before `file_path` discard any statement containing it. Since statements OR together, separate label statements keep working there.
6. **Choose the effect.** A matching `deny` beats a matching `allow`, and the first `allow` for an `(action, resource type)` pair makes that scope default-deny. A document with no path, either unsaved or one whose path Office cannot report, never matches a `deny` but is refused under an `allow` list.

Only the open document is gated this way. Uploads have no path, so `file_path` never matches `uploaded_file`. After a save to a new location, the new path applies once the pane regains focus. The `description` text shows up in UI copy and telemetry and is never matched.